Since breakfast, Lars has committed changes and switched branches several times in one Claude Code session on a game engine repository. When the long conversation gets summarized, he worries that Claude will be left with the morning's picture of the repository, and he prepares to describe the current state himself.

Claude Code refreshes that picture during compaction, the step that summarizes conversation history to fit the context window. If the session started with a git status snapshot, Claude Code reads a fresh snapshot from the repository after compaction, so the morning's version isn't what Claude works from.

The refresh is conditional on the session having started with a snapshot. When Lars wants Claude to see the state at another moment, he can run `!git status` in the session, which puts the command and its output into context.